Tomasz runs infrastructure for a small logistics company. A developer has proposed an AI agent that looks up shipments stored in MongoDB Atlas, and Tomasz is listing what his team would have to operate: something to run the agent's reasoning loop, an isolated place for it to execute commands, and a connection to the database.

With Claude Managed Agents, the first two items come off his list. Anthropic hosts the agent loop and its sandbox, which is what "Managed" means. The only thing his team hosts is the data path to MongoDB. In the recommended setup, that path is the application's own process: it drives the agent through the beta surface of the Anthropic SDK (`client.beta.*` in Python), runs queries with `pymongo` when the agent calls a custom tool, and sends the results back. The MongoDB credential stays on the team's side.